Meal-kit orders are analyzed by an agent whose backend runs as short-lived functions that store only the chat messages. Claude's script asks for supplier stock levels, a fresh function sends the answer, and the Claude API rejects the request.

The container ID was dropped. In programmatic tool calling (code execution tool version `code_execution_20260120` or later), Claude's code pauses inside a container while waiting for a tool result. Passing the ID back reuses that container and keeps its state. While a programmatic call is pending, the ID is required rather than optional.

The backend should persist the `id` from the paused response's `container` field and send it with the Python SDK:

```python
response = client.messages.create(
    model="claude-opus-5-6",
    max_tokens=4096,
    container="container_xyz789",
    messages=history_with_tool_result,
    tools=tools,
)
```

Here `history_with_tool_result` is the full conversation ending in a user message of only `tool_result` blocks, and `tools` is the original array.